The on-demand Anthropic webinar "Claude for Investing Teams" includes real demos along with best practices for rolling Claude out to investment teams. These come from real firms such as Apollo, and Anthropic describes the rollout practices as proven. Apollo is also represented among the featured speakers by Victoria Yeow, a Private Equity Principal at the firm.